Region codes in the Claude API's beta Google-managed data controls identify where a key or bucket is set for Claude on Google Cloud's Agent Platform. The Google endpoint that receives a request determines its region:

- `us`: the US multi-region endpoint and the regional endpoint of every location whose name starts with `us-`
- `eu`: the EU multi-region endpoint and the regional endpoint of every location whose name starts with `europe-`
- `sg`: the `asia-southeast1` regional endpoint
- `global`: the global endpoint, wherever Google serves the request

Anthropic may add regions.